**`rate_limits.list(model="claude-opus-5-6")` and its workspace counterpart**

`client.beta.organization.rate_limits.list(model="claude-opus-5-6")` is one of two rate limit reports in the Claude Admin API, shown here filtered by model. The second, `workspaces.rate_limits.list`, reports on a single workspace given its `wrkspc_...` ID. The `model` and `group_type` filters are optional. Both lists support pagination, so page them like other list endpoints in the Python SDK.

```python
client.beta.organization.rate_limits.list(model="claude-opus-5-6")
client.beta.organization.workspaces.rate_limits.list("wrkspc_...")
```